**Collecting events by channel or by Bundle**

Grouping Claude Tag's Activity Feed events by Slack channel or workspace means reading its agent ID from two fields. The setup, update, and removal events (`ccr_agent_created`, `ccr_agent_updated`, `ccr_agent_deleted`) keep it in `agent_id`. The Bundle attach and detach events (`ccr_agent_proxy_profile_bound`, `ccr_agent_proxy_profile_unbound`) keep it in `scope_id`. Grouping by Bundle takes one field: apart from some replaced secrets, Claude Tag's `ccr_agent_proxy_` events put the Bundle's `id` in `profile_id`. Only Claude Enterprise organizations can use the beta Claude Tag API.